**I thought tool permissions in Claude Managed Agents were a plain on/off switch. Is there anything between "always run" and removing the tool?**

There is. Permission policies decide what happens to each tool call, and they offer three treatments: the call is allowed, the call waits until you approve it, or the call is checked by the server. Waiting for approval and server checking are the middle ground that you're asking about.

These policies reach every kind of tool that the agent has: built-in tools, MCP tools and custom tools. A bash command from the built-in toolset, a call to an MCP server's tool and a call to a tool you defined yourself all come under permission policies.